Getting AI agents to complete development work correctly while people step in less often is the stated goal of a plugin on the Claude marketplace. Its method, as its listing puts it, is to reason across "your code, conversations, issues, docs, product, and production systems" rather than looking at code alone. The plugin that makes this claim is called Unblocked.